**Turning on Remote Control for every session from VS Code**

A VS Code user who wants Remote Control enabled for all of their Claude Code sessions got a switch for it on July 7, 2026, with version 2.1.203. That release placed the switch in Settings as a toggle, and the label on it read "Enable Remote Control for all sessions".